**Prompt assembly: per-request values in `system`**

Prompt assembly is the code that builds the top-level `system` prompt and the first user message of a Claude API request. On models with preserved thinking (Claude Fable 5.2 and 5.1, Claude Mythos 5.2 and 5.1, Opus 5.5+, Sonnet 5.5+, Claude Haiku 5.5), both are recorded in the `signature` of later `thinking` blocks, so a value computed per request is a likely hidden edit. Check for date or time, working directory, an account or user line, git status, memory or instruction files re-read from disk, feature flags, model or client version strings, and token or turn counters.